The brand-guidelines skill in anthropics/skills manages fonts by relying on what the system already has. If Poppins and Lora are installed, it uses them. If they are unavailable, it falls back automatically to Arial for headings and Georgia for body text. No font installation is required to use the skill, though it recommends pre-installing Poppins and Lora in the environment for best results.